**Referee report: threats to validity in Anthropic's deep-research scores for Claude**

*Study under review.* Anthropic evaluated Claude models on DeepResearch Bench II (Li et al., arXiv:2601.08536, 2026), whose 132 tasks in 22 domains are graded on expert-derived binary rubrics. Main runs date from November 3, 2026.

*Sampling.* Only 50 tasks were used, split evenly between English and Chinese, with 3 runs per setting and one attempt per task. Claude Sonnet 5.5 ran only at `high` effort and Claude Opus 5.5 only at `medium`, so the data show nothing about their other effort levels. Claude Fable 5.1 and pre-release Claude Fable 5.2 each ran at `low`, `medium`, and `high`.

*Judge.* Claude Opus 4.6 applied the rubric protocol in place of the benchmark's original judge. Anthropic notes that its own judge may favor the house style and that the scores are not comparable with the leaderboard.

*Uneven tool behavior.* The search tool cut queries longer than 120 characters at the last whole word, and the agent was told so. The cut applied to 57% to 59% of searches on Claude Fable 5.2, 49% on Claude Sonnet 5.5, and 26% to 31% in the other settings.

*Control.* Runs on November 6 and 7, 2026 addressed this, with three runs each of Claude Fable 5.2 and Claude Opus 5.5 in a cutting set and in a refusing set. On the 43 tasks scored in both, Claude Fable 5.2 at `high` was 0.9 points behind under cutting (95% interval 1.0 above to 2.7 below) and 1.9 behind under refusal (0.0 to 3.7). The gap grew by 1.0 point, with an interval from 0.8 smaller to 2.8 larger, which is not a measurable change.

*Assessment.* The results describe differences among these settings in this harness, subject to the judge caveat.